**Recommended directory layout for a custom skill**

The Claude Cookbook's layout for custom skills gives each skill its own folder containing SKILL.md. Other items are added as needed: `scripts/` holds modular Python or JS files, `tests/` holds unit tests for those scripts, `REFERENCE.md` holds additional documentation, and `assets/` holds items such as logos and templates. A custom skill is a package that teaches Claude your organization's workflows and knowledge.

```
custom_skills/
├── financial_analyzer/
│   ├── SKILL.md
│   ├── scripts/
│   └── tests/
├── brand_guidelines/
│   ├── SKILL.md
│   ├── REFERENCE.md
│   └── assets/
```